A code-review bot on Claude Sonnet 5.5 trims its history by deleting whichever reasoning blocks are longest. Some sit in the middle of the conversation, and everything after them starts failing.

Sonnet 5.5 has preserved thinking, and the Claude API's check accepts only a contiguous window of the original `thinking` blocks, with adjacent blocks in one turn counting as one. The bot may drop a run from the front, oldest first (after a compaction block, the oldest after it). It may drop a run from the back, or do both.

With blocks A to E, sending B, C, D passes. Sending A, B, D, E fails D and E, because removing a middle block fails the block after the gap and every one after that. Reordering fails the same way. The developer switches to trimming from the ends.